The `xlsx` skill, the spreadsheet instructions used by the Excel demo agent in Anthropic's claude-agent-sdk-demos repository, opens its output requirements with a rule headed "Zero Formula Errors". It applies to all Excel files: every Excel model must be delivered with no formula errors at all. The error values it names are #REF!, #DIV/0!, #VALUE!, #N/A and #NAME?.